**How does billing actually work if I use Claude through a Console account? Do I get a bill later, or do I pay first?**

For most organizations, you pay first. When you use the Claude API, the playground, or Claude Code through a Claude Console account, the usual method is prepaid usage credits, which are a balance you buy ahead of time and draw down as you use Claude. The exception is an organization that has an invoicing arrangement. Those organizations are billed monthly instead of buying credits. So the answer depends on your organization's setup: with an invoicing arrangement you get a monthly bill, and without one you should expect to work from prepaid credits.